Plugins in a smart-home assistant register their actions in whatever order they load, and the list is rebuilt for each Claude API request. Long sessions also drop to a different Claude model late in the chat. Cache reads disappear unpredictably.

Both habits defeat prompt caching, which reuses a prompt prefix only while its bytes match exactly. The render order is `tools`, then `system`, then `messages`, so tools sit at position 0. Adding, removing or reordering a single tool mid-conversation invalidates the entire cache, including the system prompt and the history. The developer should hold the tool set fixed for the conversation and serialize it deterministically, sorted by name.

Changing models loses the cache as well, because caches are model-scoped and the second model cannot read the first model's entries. One conversation should stay on one model.